Payroll in Gusto can be prepared and run, with hours, bonuses and reimbursements filled in, by an agent working through Claude Marketplace connectors and plugins. The same agent can look for unpaid invoices in Stripe or Intuit QuickBooks and draft reminders, and it can surface missed messages in Slack and Gmail and help with the replies. Anthropic lists these three jobs among the abilities of Claude Duet, its app where Claude works as a proactive agent.